# "Items Claude can handle" in Claude for Outlook triage

"Items Claude can handle" is one of three groups that Claude for Outlook produces when it sorts unread mail, alongside action items and noise. A short acknowledgment is a typical member. Each item in the group arrives with an action that Claude proposes, and the replies are drafted once the user says so, for example with "Draft replies for everything you can handle". The drafts stay unsent until the user clicks Send. The add-in is available on Pro, Max, Team, and Enterprise plans and through third-party platforms, but not on the Free plan.